"Which call does this line describe?" a reviewer asks on a pull request for a chess coaching app. The change makes the coach attribute its advice to the app's own opening guides, and the description says only "eligible", with no endpoint named.

The change uses search results on Claude Platform: `search_result` content blocks that hand Claude the app's text along with a source and title to cite. Their data handling status is listed for one applicable endpoint, `/v1/messages` with a `search_results` source. That is a Messages API request that carries blocks like this one:

```json
{
  "type": "search_result",
  "source": "https://example.com/openings/caro-kann",
  "title": "Caro-Kann Basics",
  "content": [{ "type": "text", "text": "Black answers 1.e4 with 1...c6." }],
  "citations": { "enabled": true }
}
```

The developer can now write the line in full: for that endpoint, search results are HIPAA eligible and zero data retention eligible, and restrictions on zero data retention apply to Covered Models.